Three habits explain how one model holds a long task together, in the view of Joe Renner, a researcher at the finance platform Hebbia. The model does not lose sight of any part of a request, it prompts its own sub-agents and tools so that the right facts return, and it grounds claims in the source instead of inferring them. Renner credited these habits for wider-ranging reasoning over the data in open-ended analysis, which produced conclusions his team considered worth a closer look. He was describing Claude Fable 5, in a July 2026 claude.com article.